Whenever a wedding seating planner on Claude Fable 5.2 hits `The block is bound to a different conversation`, its error handler wipes the chat and makes the couple start over. The cause is code that rewrites the guest list in an early message, and the repair is a week away.

A gentler bridge exists in beta for Claude Fable 5.2 and Claude Mythos 5.2. That 400 error comes from the prefix check, which rejects edits made ahead of a thinking block. To continue instead:

1. Send the `thinking-binding-controls-2026-08-01` beta header.
2. Set `thinking.block_binding.prefix_mismatch_behavior` to `"drop_block"`.

The API then drops the affected thinking blocks, carries on, and names each one in a top-level `input_transformations` array. This is a stopgap only. Dropping blocks can raise output tokens, so the guest-list rewrite still has to be fixed.